"Connection" is the Claude Platform OAuth (beta) term for what ties a customer's Claude organization to a developer's OAuth app, the app being the product's registration with Anthropic. The customer approves the app a single time, and that approval creates the connection. It then stays in place until one of the two sides ends it, either the customer or the developer. Linked billing, where the customer's organization pays for usage in the product, relies on it.